Diego builds software for an outdoor events company. His weather function returns a plain Go string, and he is unsure how to reshape it so that its answer can go back to Claude.

With the Anthropic Go SDK's `toolrunner` package, the function that executes a tool is called a handler, and it follows a set form. It receives a `context.Context` and the tool's input struct, and it returns an `anthropic.BetaToolResultBlockParamContentUnion` plus an `error`. Text goes in the union's `OfText` field as a pointer to an `anthropic.BetaTextBlockParam`, followed by `nil` for the error.

```go
type GetWeatherInput struct {
	City string `json:"city"`
}

handler := func(ctx context.Context, input GetWeatherInput) (anthropic.BetaToolResultBlockParamContentUnion, error) {
	return anthropic.BetaToolResultBlockParamContentUnion{
		OfText: &anthropic.BetaTextBlockParam{
			Text: fmt.Sprintf("Weather in %s: 72°F, sunny", input.City),
		},
	}, nil
}
```

Diego wraps his string this way and passes the handler to a constructor such as `toolrunner.NewBetaToolFromBytes`.